Listing N sessions from a `SessionStore` adapter could drop from N round-trips to 1 as of version 0.1.65 of the Claude Agent SDK for Python. The gain applied to stores that keep summary sidecars maintained at append time, because `list_sessions_from_store()` no longer had to load full transcripts from them. Two additions supported these O(1)-per-session list views: the helper `fold_session_summary()` and a protocol method that stores may optionally implement, `list_session_summaries()`.